**Q: I wrote my raw frame delegate for the Zoom Video SDK on Windows. How do I connect it to a particular user's video?**

Get the user's raw data pipe and subscribe your delegate to it. In the Zoom Video SDK for Windows, `user->GetVideoPipe()` returns an `IZoomVideoSDKRawDataPipe*`, and its `subscribe` method takes two arguments: a resolution and the object implementing `IZoomVideoSDKRawDataPipeDelegate`. The Zoom plugin's `video-sdk/windows` skill shows it this way, where `VideoRenderer` is the delegate class:

```cpp
IZoomVideoSDKRawDataPipe* pipe = user->GetVideoPipe();
VideoRenderer* renderer = new VideoRenderer();
pipe->subscribe(ZoomVideoSDKResolution_720P, renderer);
```

The example asks for `ZoomVideoSDKResolution_720P`. After subscribing, the delegate's `onRawDataFrameReceived` override is where the user's YUV420 frames are handled.